**Q: Can Claude pull Richpanel reports? Which metrics?**

Yes, through the Richpanel AI connector listed in the Claude marketplace. Richpanel says the connector pulls reports "in one ask," meaning a single request. The listing names four measures: volume, first response, resolution time and CSAT, which is the customer satisfaction score. The connector can also compare Richpanel's AI against your human support team. A support lead could, for example, ask Claude how resolution time and CSAT differ between the AI and the human team. The connector's tool list includes `get_available_metrics` and `query_analytics`.